An administrator setting up Claude Desktop for an agency has to decide which domain goes in front of the path `/gateway-api/user/bootstrap`. The answer is whichever domain name the agency uses to access Claude for Government, and the agency's Anthropic representative can confirm it when there is doubt. That domain is called the Claude for Government host, and it forms the first part of the address held in Claude Desktop's `bootstrapUrl` setting.